**Destinations that remain in an air-gapped style deployment**

A network team planning the tightest deployment of Claude Desktop on third-party (3P) should expect the app itself to contact a short list of places: the inference endpoint, the OTLP collector, GitHub and the repository's `origin` during Code sessions, and `downloads.claude.ai` when a session starts. That download fetches the VM bundle and Claude CLI binary, and deploying the offline installer removes it. Separately, the update check made by Claude's virtual machine still happens directly. This traffic pattern belongs to the Locked down security profile, intended for air-gapped or maximally restricted environments.